`agent.tool_use` and `agent.thread_message_sent` are both absent when a Claude Managed Agents (beta) session's primary thread consults its advisor, the model configured for mid-turn guidance. Neither event is emitted for a consultation. A client sees it instead through the lifecycle events of the `anthropic.advisor` thread and through the `agent.thread_message_received` event that brings the advice to the primary thread.